**Q: It's our own key and our own deployment, so unpausing it from the agent's `limited` sandbox should be allowed, right?**

No. Running or unpausing a deployment from a `limited` cloud sandbox in Claude Managed Agents (beta) is restricted for a key from any organization. The session's organization's key gets 400, and another organization's key gets 400 or 403.

The same errors cover these calls:

- Redeeming a fallback credit (some Messages API requests).
- Creating or updating agents, sessions, environments or deployments.
- Sending session events.
- Adding a file to a session.
- Rotating a repository's token.

These errors reach sandboxes in stages from December 14, 2026. Your unpause call may succeed today, but you should move it out of the sandbox anyway.